Priyanka manages a six-person product group. Everyone on it uses AI daily, yet her Monday meetings still start with people comparing notes on what their separate chats told them. She wants structured learning material on how a whole team, not just each individual, should work with AI agents.

Claude Academy has a course for this, "Building effective human-agent teams." Its lesson "Why multiplayer AI matters" has two stated goals. The first is being able to explain how work changes when a team goes from single-player AI, where each person uses AI alone, to multiplayer AI, where humans and agents share a space and context. The second is identifying the specific team norms that help multiplayer agents support a team effectively. The lesson follows Lantern, a made-up team close to launching a health tracker app, and is at https://academy.claude.com/courses/building-effective-human-agent-teams/why-multiplayer-ai-matters.